**Troubleshooting: a self-hosted agent lists `web_fetch` but never fetches a page**

*Symptom.* On a self-hosted Claude Managed Agents server, web tools are turned on and the agent's definition shows `web_fetch` or `web_search`. The agent never uses the tool, and no error is reported.

*Likely cause.* The inference provider, which is the service that answers the server's model calls, does not support that tool. In this situation agents simply run without it. The definition goes on listing the tool, so reading the definition cannot confirm that the tool is active.

*Diagnosis.* Look up the server's `inference.provider` value, and the `format` setting if the provider is your own model gateway, then compare it with this table.

| Provider | `web_search` | `web_fetch` |
| --- | --- | --- |
| `anthropic` | Yes | Yes |
| `foundry` | Yes | Yes |
| `gateway`, `anthropic-messages` format | Yes | Yes |
| `vertex` | Yes | No |
| `bedrock` | No | No |
| `gateway`, any other format | No | No |

On `vertex`, an agent can search while being unable to fetch, which makes the gap easy to overlook.

*Fix.* Give the affected agents web access through a custom tool or an MCP server. Both routes work on any provider, because custom tools, MCP tools and worker-run tools do not depend on which provider is configured.

*Prevention.* Web tools are one of several provider-dependent features that can be absent without an error. Check support before picking or changing a provider, and consult that provider's documentation as well, since availability can also vary with the model and the region.